**Scope of a `multiagent` type change: existing sessions are excluded**

A `multiagent` type change made through `agents.update()` alters the Claude Managed Agents (beta) agent but leaves its existing sessions alone. Each session that was already there at the time of the update goes on with the old block. If the agent moved from `coordinator` to `multiagent_20261001` with workflows enabled, those earlier sessions still follow the `coordinator` configuration: delegation to the listed agents only, and no workflow runs.